A contractor copied `"idleCompaction": false` into his settings, and Claude Code still summarized a long conversation while he was away from his desk. The JSON is valid, but his installation is a version older than v2.1.290.

The version explains it. The `idleCompaction` key requires Claude Code v2.1.290 or later, and earlier versions ignore it. On those versions, the way to stop idle compaction, the summarizing of a long conversation left unattended, is to turn off `autoCompactEnabled`:

```json
{
  "autoCompactEnabled": false
}
```

This works because idle compaction runs only while `autoCompactEnabled` is on, but that setting is the switch for auto-compaction itself, so it goes off too. Once he is on v2.1.290 or later, the `idleCompaction` key takes effect.